A revenue operations analyst at a furniture wholesaler wants to start tracking each customer's preferred delivery region, and no field exists for it yet. She also wants to see how the existing records are structured before adding anything. Her team uses Day AI, an AI-Native CRM, and she is checking what its Connector for Claude offers.

Three tools in the Day AI Connector's listing in the Claude marketplace deal with the schema, meaning the structure of the CRM's data, and with properties, the fields on its records. They are `read_crm_schema`, `update_property_definition` and `create_custom_property`. By their names, the first matches her wish to see the structure, the third matches her missing field, and the second applies to a property that already has a definition.